**Inflated token totals from parallel tool use**

A token sum that comes out too high in a Claude Agent SDK application can result from adding up every assistant message. A turn in which Claude calls several tools might emit four messages that repeat one set of usage numbers, and those should count once. Keying on the identifier that they share fixes this:

```python
usage_by_id = {}
# for each AssistantMessage:
usage_by_id[message.message_id] = message.usage
```

That identifier is `message.message_id` in Python and `message.message.id` in TypeScript.